**Worked example: one claim under Acme Insurance's fictional rules**

The rules applied here come from `cost_optimization/assets/policy_manual.md`, a sample auto claims adjudication manual in Anthropic's claude-cookbooks GitHub repository. Acme Insurance does not exist, and the manual's figures and codes are sample data, not actual insurance rules. The claim amounts below are illustrative.

**Step 1: total loss.** Suppose a car has an actual cash value (ACV, replacement cost minus depreciation) of $20,000 and a repair cost of $16,000. The manual's Standard Total Loss Formula totals a vehicle when repair cost is at least 75% of ACV. Here the ratio is 80%, so the car is totaled, assuming no higher state-mandated threshold applies.

**Step 2: settlement.** The manual computes it as ACV plus applicable taxes and title fees, minus the deductible and any prior damage deduction. With $1,300 in taxes and fees, a $500 deductible and no prior damage, the result is $20,800.

**Step 3: neighboring payout rules.** The same payout-calculation part of the manual addresses replacement cost versus ACV, supplements (damage discovered after teardown), subrogation (recovery from the other party's carrier), salvage and towing, and diminished value. Towing from the scene is covered up to $250 without endorsement. If the insured is 50% or less at fault, a subrogation feature opens at first notice of loss.

**Step 4: exclusions.** A table of made-up exclusion and denial codes comes after the payout rules, listing a policy form reference and notes for each. Had the car been carrying rideshare passengers for pay on a personal policy without endorsement END-CU-22, EXCL-05 (commercial use, PP-00-01 §A.6) would apply. A denial would then have to cite that code and quote the controlling policy language.